Olu wrote a small script that blocks Claude Code from pushing to the remote. It looks at the start of each shell command and refuses anything beginning with `git push`. After he turned on Code Mode, the experimental feature in which Claude writes JavaScript that makes tool calls, a push from a subfolder went through.

His script is a `PreToolUse` hook, a check that runs before a tool call and can allow or block it. The trouble is that it reads only the beginning of the command. In Code Mode, a `git push` in a folder named `app` can reach the hook like this:

```bash
cd 'app' && git push
```

The fix is to make the hook check each part of a command, the way Claude Code's Bash permission rules do, so that the `git push` after `&&` is caught.